**The vendor-agreement-review skill**

Anthropic's GitHub repository anthropics/claude-for-legal contains a plugin called commercial-legal, also titled Commercial Counsel. One of its files, `commercial-legal/skills/vendor-agreement-review/SKILL.md`, defines a skill for reviewing an inbound vendor agreement against a legal team's playbook. The skill flags deviations from that playbook, assesses risk, generates specific redline language and routes the matter to the right approver.

Users do not call it directly. Its front matter includes these lines:

```yaml
name: vendor-agreement-review
user-invocable: false
```

It is a reference skill, loaded by the `/commercial-legal:review` command when a vendor MSA, services agreement or similar document is detected.

The playbook lives in the team's practice profile at `~/.claude/plugins/config/claude-for-legal/commercial-legal/CLAUDE.md`, and the skill instructs Claude to read that file before it reads the contract. The playbook is the source of truth for five things: the team's standard positions (its own, not the market standard), the fallbacks it has accepted before, what it never accepts, who approves what, and the one deal-breaker to check first.

That last item can end a review early. When the contract contains the deal-breaker, Claude is told to put it at the top of the memo and stop the detailed review. The skill reasons that spending 30 minutes on liability caps is pointless if, for instance, the agreement gives the vendor rights to use customer data for training.

Otherwise the product is a review memo that a lawyer can act on in one pass. Each issue carries a severity, a business-impact explanation, a proposed fix and, if one is needed, an escalation call. Fixes are to be written as specific redline language, not as a vague "consider revising."